**Q: Am I right that Zoom Team Chat card buttons come in only three styles, and that the red one is called Danger?**

Yes, that matches the message card reference in the partner-built Zoom plugin. A button in an `actions` component, the component that holds clickable buttons, takes one of three values in its `style` field:

- `Primary` gives a blue button.
- `Danger` gives a red button.
- `Default` gives a gray button.

The reference writes each value with a capital first letter. Here is one button of each style:

```javascript
{
  "type": "actions",
  "items": [
    { "text": "Approve", "value": "approve_500", "style": "Primary" },
    { "text": "Reject", "value": "reject_500", "style": "Danger" },
    { "text": "View Details", "value": "details_500", "style": "Default" }
  ]
}
```